# How to set up Claude Tag triage in a Slack request channel

These steps turn Claude Tag into the triager for a Slack channel that collects requests. Paste the two setup messages in the order shown.

**Step 1. Invite Claude.** If Claude isn't a member of the channel yet, run `/invite @Claude`.

**Step 2. Assign the standing role.**

```text
@Claude remember for this channel: when someone tags you on a request, check whether it duplicates something already reported, answer it directly if the answer exists, and otherwise route it to the right owner with a one-line summary. Track recurring themes.
```

The opening words matter. "Remember for this channel" stores the role in channel memory, which makes it apply in everyone's threads rather than only in the threads of the person who sent it.

**Step 3. Announce the convention.** The role is written for requests that tag Claude, so tell requesters to include `@Claude` when they post. Pin that convention, or put it in the channel topic.

**Step 4. Schedule the weekly rollup.**

```text
@Claude every Friday at 3pm, post a summary of this week's requests: how many, top themes, and anything still unrouted, including posts that didn't tag you.
```

Keep the last clause. "Including posts that didn't tag you" makes the recap a sweep, so a request that arrived without a mention is still caught.

**What to expect.** Tagged requests get an in-thread reply in which Claude answers what it can, marks duplicates and routes the rest. The Friday summary is posted at the top level of the same channel.